`disableClaudeAiConnectors`, the Claude Code setting that turns off claude.ai connectors, follows narrower rules in the Claude desktop app's local and SSH sessions. There it takes effect only when it comes from the managed settings that reach the session, and it needs Claude Desktop v6.6395.0 or later. Even then, it doesn't remove everything: some connectors that Anthropic adds with no sign-in, Claude Docs among them, remain on in those sessions.